A SPIFFE ID template of your own in Idira Secure Workload Access is handled by creating first and confirming second. Set up the Workload Identity Federation rule for the Claude API using the ID you expect the template to produce. Afterward, check the claims of a JWT-SVID, the identity token issued to the workload, and make sure `sub` is the SPIFFE ID the rule matches. Decode the token where the workload runs, never in a web-based decoder.